Supplying credentials to a Go client for the Claude API involves two checks: how the key reaches the client, and what the key is scoped to. In the Anthropic Go SDK, the key can be handed over when the client is built:

```go
client := anthropic.NewClient(
	option.WithAPIKey("my-anthropic-api-key"),
)
```

Without that option, the SDK defaults to `os.LookupEnv("ANTHROPIC_API_KEY")`. As for scope, a personal key or service account key that is scoped to the organization also needs a workspace ID, and the request header for it is `anthropic-workspace-id`.